Claude Mythos 5.1 has a max output of 128K tokens on the synchronous Messages API, and it is absent from the list of models that support the `output-300k-2026-03-24` beta header. That header permits up to 300k output tokens on the Message Batches API. The listed models are Claude Opus 5.5, Opus 5, Opus 4.8, Opus 4.7, Opus 4.6, Sonnet 5.5, Sonnet 5, Sonnet 4.6 and Haiku 5.5.